A team with no wish to operate its own machines for agent tools can have Anthropic's infrastructure run the session container in Claude Managed Agents. A team that wants tools executed on its own infrastructure can arrange that instead. The environment records the decision in a single field, `config.type`, set to `"cloud"` for the first arrangement and `"self_hosted"` for the second:

```json
{"config": {"type": "cloud"}}
```